**One chat's messages split across two objects**

Suppose a user sends messages in a chat, Claude then successfully creates the first file of that UTC day, and the user keeps writing. The earlier messages land in `chat` and the later ones in `sessions`, the two objects within `chat_cowork_unified_metrics`. Either object's `message_count` can rise or fall as a result. Connector use divides the same way in most chats, and the combined totals of `connectors_used_count` or `distinct_connectors_used_count` can move up or down. This behavior belongs to List User Activity in the Claude Enterprise Analytics API, for chats reached by the November 20, 2026 session rule.